Someone at a plant will eventually repeat the overnight report, whether an export arrived late or the first result was doubted. If that produced two reports for one day, the morning meeting would dispute which to believe. Repeating a production day therefore replaces its stored record under the same key and refreshes the existing dashboard. This property, idempotence, is required of the `morning-plant-pulse` skill in Anthropic's Claude for Manufacturing plugin.